**Questions and answers: plans, cloud platforms and data controls for Claude Code**

*Which document do these answers come from?*
They come from "The enterprise guide to securing coding agents," published on claude.com and dated November 23, 2026. It shows security and technical leaders how to understand and bound risk as they scale Claude Code, with two chapters that scope the risk followed by three that bound it.

*Does it apply to a company that uses Claude through a cloud provider?*
The guide is written for organizations on Claude Team and Enterprise plans. For those that reach Claude through a provider such as AWS, Google Cloud, or Microsoft Azure, it says the same principles and local controls apply.

*What encryption options exist on those platforms?*
Three are listed. Amazon Bedrock offers customer-managed keys in AWS KMS, Google Cloud offers CMEK, and Microsoft Foundry has its Hosted on Azure option.

*Which parts of Claude Code have BAA coverage?*
Coverage under a BAA (business associate agreement) is available on Enterprise plans and extends to the Claude Code CLI and the desktop app's Code tab in local mode. It takes effect once the HIPAA configuration is applied.

*What is Enterprise Frontier Safeguards?*
It combines two things: the privacy of zero data retention, and safeguards for detecting misuse across highly capable models. Data can be encrypted with the customer's own keys and kept, for a limited time, in storage the customer controls.

*Was it available to every customer when the guide came out?*
The November 23, 2026 guide described Enterprise Frontier Safeguards as rolling out in phases.